# Glossary: Authenticating Inference Hooks Requests

These terms apply to Inference hooks, a feature available only to Claude Enterprise organizations.

**AI security server.** The HTTPS service that an organization runs. Anthropic sends it a `POST` for each governed request, and it answers with an allow or deny verdict.

**Standard Webhooks.** The specification that Anthropic follows when signing those requests. It uses three headers. Anthropic writes their names in lowercase, but a proxy may change the case, so normalize before reading, for example in Python with `{name.lower(): value for name, value in headers.items()}`.

**`webhook-id`.** An identifier unique to one delivery, with the same value as `request_id` in the body. It works as an idempotency key and forms the first part of the signed payload.

**`webhook-timestamp`.** The signing moment in Unix seconds, written as a decimal string. A value more than 5 minutes ahead of or behind the server's clock means rejection, which protects against replayed requests.

**Signed payload.** The sequence `{webhook-id}.{webhook-timestamp}.{raw body bytes}`.

**`webhook-signature`.** A space-separated list with at least one entry shaped `v1,<base64>`. Each entry is an HMAC-SHA256 of the signed payload. The server computes its own value and accepts the request when any entry equals it under a constant-time comparison.

**Unsigned request.** A request that arrives without a signature. The server should refuse it, because Inference hooks cannot be enabled without a signing secret, and setup generates the secret early enough that even the first connection test is signed. The one exception is an organization that enabled the feature before secrets were required. It sends unsigned requests until its administrator generates a secret, and its server accepts them only until the administrator confirms that the secret exists.